Only the message text survives in the old log files of an airport parking service, and a developer is backfilling error codes for failed edits to Claude's configuration. Two lines mention encryption keys that the organization "may use". Both belong to `cmek_not_ruled_out`, a `400` Bundle error of the Claude Tag API (beta, Claude Enterprise only). Its two messages are:

```text
{field}: entries cannot be added through this API for an organization that may use customer-managed encryption keys
```

```text
this API stores no {credential or domain} for an organization that may use customer-managed encryption keys
```

Braces mark a varying part. The words "may use" separate these lines from the messages of `cmek_operation_unsupported`, which say "uses". The code covers an organization that uses customer-managed encryption keys, is approved for them, or has a setup in which Anthropic can't rule them out. New log entries can record `error.details.error_code` directly.